**Q: I keep seeing something called "Litigation Legal" mentioned for Claude. What is it, exactly?**

Litigation Legal is a plugin listed in the Claude marketplace, at claude.com/marketplace/plugins/litigation-legal. Its listing describes it first as a manager for a litigation portfolio, meaning the whole set of cases a lawyer or team is responsible for. Five areas fall under that management: matters, deadlines, holds, demands and outside counsel. The marketplace page carries an "Add to Claude" link for adding the plugin, along with a "What's included" list of its components. Portfolio management is only half of the description, since the listing says the plugin also does litigation work such as claim charts and brief drafting.